**Conversation content and activity events in the Claude Compliance API: a comparison**

The Claude Compliance API offers programmatic access to two kinds of data, which Anthropic calls conversation content and activity events. They differ in what they contain and in which products they come from.

| | Conversation content | Activity events |
|---|---|---|
| Products covered | Claude Enterprise | Claude Enterprise and the Claude Platform |
| Items named by Anthropic | Chats, uploaded files and projects | Logins, admin actions and configuration changes |

By Anthropic's description, a chat, a file uploaded to Claude Enterprise and a project all count as conversation content. A login, an action by an administrator and a change to configuration are all activity events.

Product coverage is the second difference. Anthropic describes conversation content as coming from Claude Enterprise and names no other product for it. Activity events have the wider reach, because they span both Claude Enterprise and the Claude Platform.

The distinction applies to Claude's integrations with security and compliance tools, since all 28 that Anthropic introduced in the Claude changelog (some in preview or coming soon at that time) are built on the Compliance API. Those integrations fall into categories such as DLP (data loss prevention), SIEM (security information and event management), identity and eDiscovery (electronic discovery).